Changing the owner of clips in the Zoom Clips API is a POST request to `/clips/transfers`, and checking the status of a transfer task is a GET request to `/clips/transfers/{taskId}`.

```
POST /clips/transfers
GET  /clips/transfers/{taskId}
```

The partner-built Zoom plugin for Claude lists these in its `clips.md` file, where the ownership transfer has the operation ID `Transferclipsowner` and the status check has the operation ID `Transfertaskstatuscheck`.